Fourteen days without approval, or a refusal from Anthropic, leaves only test users able to sign in to a live Sign in with Claude OAuth app (beta) that you edited. A second edit won't reset the count. Until that point, sign-in usually continues, although users are shown your homepage's hostname instead of the app's name and logo; a changed hostname is the exception and restricts access until approved. Among the edits that start this review, and that save immediately, are changes to the app's name, logo, or homepage.